# Usage Credits on Paid Claude Plans: How They Relate to Plan Limits

A paid Claude subscription for individuals (Pro, Max, or Ultra) includes a set amount of usage. Usage credits are the option for continuing past that amount. With them, a subscriber who reaches an included limit moves to consumption-based pricing, paying as they go at standard API rates, and is not blocked.

## The limits that credits extend

The limits differ by plan:

- Most paid plans have two limits: a session limit that resets every five hours, and a weekly limit.
- Ultra has a weekly limit. Verified Ultra accounts have no five-hour limit.
- Max and Ultra add a separate weekly limit for Fable.

## Resets keep their schedule

Running on usage credits leaves the reset timing alone. A session limit, where the plan has one, still resets every five hours, and weekly limits still reset once a week. A Pro subscriber who uses up a session and continues on credits sees the session limit reset at its usual time. For a verified Ultra account, only the weekly resets matter, because there is no five-hour limit to reset.

## Billing

The subscription price does not cover usage credits. Anthropic charges for them separately, and they show up on the bill as additional charges alongside the subscription. The rates are the standard API rates listed at claude.com/pricing#api. Prices and plans are subject to change at Anthropic's discretion.